**Q: My agent's activity log shows things like `mcp__git__git_log`. What's that naming, and what do I put in the allow list?**

In the Claude Agent SDK, a tool from an MCP (Model Context Protocol) server is named `mcp__<server>__<tool>`, with double underscores between the parts. A server registered under the name `git` yields tools such as `mcp__git__git_log`, `mcp__git__git_status` and `mcp__git__git_branch`.

The Claude Cookbook's Python observability example allows the Git server's tools with the server prefix instead of listing each tool:

```python
from claude_agent_sdk import ClaudeAgentOptions

options = ClaudeAgentOptions(
    model="claude-opus-5-5",
    mcp_servers=git_mcp,
    allowed_tools=["mcp__git"],
)
```

Here `git_mcp` is the dictionary that defines the server under the key `"git"`. The same example uses `allowed_tools=["mcp__github"]` for a server named `github`.